**Decision guide: should a Claude Enterprise organization claim its domain?**

Verifying a domain and claiming it are two different actions in Claude Enterprise. Verification is the step that must happen before single sign-on (SSO) can be configured. Claiming is optional: turning it on moves the personal accounts on the verified domain into the organization.

*Do you want existing personal accounts inside the organization?* If yes, claiming does that. If you leave claiming off, those accounts stay outside.

*Do you only want to stop new personal accounts?* Claiming isn't needed for that. The restricted organization creation setting stops new ones even without a claim, so turn it on whichever way you decide.

*Are you certain?* Claiming cannot be reversed.

*Do you meet all three prerequisites?*

- **Restricted organization creation** must be on.
- **SSO must be enforced.** Claude Enterprise supports SAML 2.0 and OIDC (OpenID Connect). The path to enforcement is to verify the domain, test SSO with a small pilot group before broad rollout, and then require SSO for all access once the configuration is validated.
- **Provisioning must be SCIM or JIT.**

The last prerequisite affects which provisioning method you pick:

| Method | How users are added | Trade-off | Meets the claiming prerequisite |
|---|---|---|---|
| SCIM (System for Cross-domain Identity Management) | Automatic sync from the identity provider (IdP) | Recommended | Yes |
| Just-in-Time (JIT) | Created at first SSO login | Simple setup, less control over access | Yes |
| Manual | Admin-managed invitations in the Admin Console | Best for small, controlled pilots | No |

An organization whose pilot runs on manual invitations alone needs SCIM or JIT in place before it can claim its domain.